**Q: plugin-dev hook skill: which event types?**

The hook development skill in the Plugin Developer Toolkit (`plugin-dev`), the toolkit for building Claude Code plugins, covers PreToolUse, PostToolUse, Stop, and 6 other hook event types. That makes nine event types in all, of which the toolkit's claude.com marketplace listing names those three. Hook development is one of the topics handled by the toolkit's 7 specialized skills, and you don't need to call it up by name: asking a question like "how do I create a PreToolUse hook?" loads the relevant skill automatically.